Read semantics is one of the in-scope specification topics in the charter of the Model Context Protocol (MCP) Filesystems Working Group, which aligns MCP Resources with filesystem behavior. The group plans to investigate which filesystem read semantics fit MCP. Two items are named: bulk reads, meaning several URIs read in one request, and the question of whether the protocol can support a `seek` operation. The charter presents both as matters for investigation.